**`provider: anthropic` upstreams and long-thinking failures**

`provider: anthropic` marks an Anthropic API upstream on a Claude apps gateway, and long-thinking failures on it have their own signature. When it is a model's only upstream, look in your proxy log for one or two requests of roughly 20 minutes followed by `502` or `504` errors. The fix is to raise Claude Code's `CLAUDE_STREAM_IDLE_TIMEOUT_MS` in a gateway policy. Leave the gateway's `timeouts.upstream_ttfb_ms` option as it is for this fix.